# Briefing: frame size and threading for raw screen shares in the Zoom Video SDK

**Subject.** Two cautions from the screen-share subscription guide for Windows in the Zoom plugin's video-sdk skill (anthropics/knowledge-work-plugins), for apps that read a shared screen through the Zoom Video SDK's raw data pipe. The pipe is the SDK object that hands frames to app code for recording, effects or computer vision.

**What the example requests.** The app subscribes with `sharePipe->subscribe(ZoomVideoSDKResolution_1080P, delegate)`. The 1080p setting is there to request high quality for screen share, and the returned `ZoomVideoSDKErrors` code is compared with `ZoomVideoSDKErrors_Success` to learn whether the subscription worked.

**Where frames end up.** The `delegate` is a `ShareRawDataDelegate`, built with a `std::function<void(YUVRawDataI420*)>` callback. Each incoming frame is forwarded to that callback, the spot for work such as writing the frame to a file, applying effects or feeding an encoder.

```cpp
auto* delegate = new ShareRawDataDelegate([](YUVRawDataI420* frame) {
    // Process share frame here
    // Example: save to file, apply effects, send to encoder
    ProcessShareFrame(frame);
});

static void ProcessShareFrame(YUVRawDataI420* frame) {
    // Your frame processing logic
    // Note: This runs on SDK thread - don't block!
}
```

**First caution: frames can be big.** The guide comments that "Share frames can be large (1080p, 4K)" and advises handling them efficiently or queuing them for asynchronous processing.

**Second caution: the thread belongs to the SDK.** Frame processing runs on the SDK thread, and the guide says not to block it. That applies to `ProcessShareFrame` and to whatever file, effect or encoder work it does directly.